The card "Claude's SSH sign-in helper isn't working on this computer" appears in Claude Desktop when the helper that shows the OpenSSH client's prompts is missing or doesn't work. On Windows, don't uninstall or reset the MSIX package, and tell the user not to, even if the card says to reinstall. Either action can delete data that is kept in the package. Update Claude Desktop or deploy a newer version instead, and contact your Anthropic representative if no newer version is available.